A code freeze begins in ten minutes, and Andre has six tasks running in his Claude project. Stopping them one by one feels slow.

In Projects (public beta on Pro, Max, Ultra, Team and Enterprise), each task runs in a thread, either as a cloud session or on your computer. The **Pause** button in **Project settings > Advanced** interrupts the project conversation and every running cloud thread. It blocks new threads, scheduled task runs and messages until the project is resumed.

A thread running on Andre's computer keeps running after a pause. To stop it, he clicks the laptop icon in its header and selects **Disconnect**.

When the freeze ends, he clicks **Resume** in the same place or on the banner that replaced the project's message box. A paused thread continues when he sends it a message after that.